**Q: `caller` on computer tool-use blocks, Claude beta Messages API. What's it for?**

It tells you which party invoked the tool call. There are two possibilities: the model made the call directly, or a server tool made it on the model's behalf. The field's type is `BetaToolUseCaller`.

A tool-use block is the object with `type: "tool_use"` that represents one tool call, and `caller` appears on the computer toolset's blocks such as `BetaComputerLeftClickToolUseBlock`, `BetaComputerMiddleClickToolUseBlock` and `BetaComputerMouseMoveToolUseBlock`. It sits beside `id`, `input`, `name` and `toolset_name: "computer"`. Because `caller` is optional, code that reads these blocks should handle one that arrives without it.